Copying an if/else from one handler into another looked harmless to the developer of a coffee importer's sourcing assistant, where Claude searches the web and runs calculations. The second handler has one more outcome to cover.

The Anthropic Go SDK has two result blocks for the Claude API's code execution tool. A `BashCodeExecutionToolResultBlock` needs a two-way check: `b.Content.Type` is `"bash_code_execution_result"`, or the result is an error. A `CodeExecutionToolResultBlock` can arrive instead when another tool lists code execution in its `AllowedCallers`, as `web_search_20260209` and later do by default. That block takes three branches: a normal result, an encrypted result, and a default that reads the error code.

```go
case anthropic.CodeExecutionToolResultBlock:
    switch b.Content.Type {
    case "code_execution_result":
        fmt.Println("stdout:", b.Content.Stdout, "exit:", b.Content.ReturnCode)
    case "encrypted_code_execution_result":
        fmt.Println("encrypted output, exit:", b.Content.ReturnCode, "stderr:", b.Content.Stderr)
    default:
        fmt.Println("error:", b.Content.ErrorCode)
    }
```